**I'd guess a Zoom App can also end up running in places like Zoom Phone or Team Chat, not only meetings, webinars and the main client. Is that so?**

That's correct. In the Zoom Apps SDK, the running context (`configResponse.runningContext`, returned by `zoomSdk.config()`) names the surface an app is in. Along with `inMeeting`, `inMainClient` and `inWebinar`, the zoom-apps-sdk skill in the partner-built Zoom plugin, in Anthropic's knowledge-work-plugins repository, lists five more values:

- `inPhone` is Zoom Phone, for a phone call app.
- `inChat` is the Team Chat sidebar.
- `inImmersive` is the Layers API surface, with full-screen custom rendering.
- `inCamera` is camera mode, a virtual camera overlay.
- `inCollaborate` is Collaborate mode, a shared state context.